**I raised `CLAUDE_CODE_MAX_OUTPUT_TOKENS`, yet Claude Code cut a reply at 64000 tokens. Is my variable being ignored?**

For that request, the variable can't help. A streaming request failed, and Claude Code re-sent it without streaming, which limits the reply to 64,000 output tokens. When the reply reaches that ceiling, you see:

```text
API Error: Claude's response exceeded the 64000 output token maximum for a request sent without streaming. The CLAUDE_CODE_MAX_OUTPUT_TOKENS environment variable cannot raise this limit.
```

Before v2.1.299, a reply cut off on such a re-sent request ended the turn with no message, as though it were complete. If some text was written before the cutoff, reply `continue` in an interactive session to get the rest, or ask for the output in smaller pieces.